**Both names of a renamed key in one configuration source**

A renamed key in Claude Desktop on 3P (third-party deployments), such as `allowedEgressHosts` with its earlier name `coworkEgressAllowedHosts`, can appear twice in the same configuration source. Claude Desktop versions that read both names then take the value stored under the newer name, unless that value is blank. This duplication can occur in a macOS or Windows export from the in-app configuration window. Anyone who edits such an exported file should keep the two values the same.